**Can a cached conversation on Claude Opus 5 move from `medium` to `high` effort midway? We send `thinking: {"type": "disabled"}` on every call, if that matters.**

It can, but not with that thinking setting. On platforms that support the feature, Claude Opus 5 accepts a per-message `output_config` that changes effort (the level of token spending) in the middle of a conversation, and the prompt cache is preserved.

The catch is that Claude Opus 5 returns a 400 error when `thinking: {"type": "disabled"}` is combined with a per-message effort change. The same error occurs with thinking disabled at `xhigh` or `max` effort.

Either of two edits avoids it. Leave the `thinking` field out of the request (it is `Thinking` in the C# and Go SDKs), or send `thinking: {"type": "adaptive"}`.